Comparing how verbose two Claude models are on the same prompts requires token counts for every call. An evaluation that runs on an official OpenAI SDK gets them in the response itself, because Anthropic's compatibility layer for the Claude API fully supports three counters. The prompt's size is reported as `usage.prompt_tokens`, the reply's size as `usage.completion_tokens`, and the total as `usage.total_tokens`. Finer detail is not offered, since the layer leaves the two `usage` details fields empty.